An update can change what a Claude Managed Agents agent on Amazon Bedrock is called and which model it uses, but it cannot blank out either one. The human-readable label must be between 1 and 256 characters long, so an empty string is invalid. A new model setting replaces the old one in full. Leaving either field out keeps the existing value. In the beta Update Agent request (`POST /anthropic/v1/agents/{agent_id}`), these two fields are `name` and `model`.